"What does one run of this thing cost?" asks the manager of a team whose Claude-powered support ticket classifier is about to go through several rounds of eval-driven improvement. The engineer's draft answer is a guess based on typical ticket length.

Real numbers give a better estimate of one eval pass at one rep, meaning every case run once. The engineer opens a recent results file, or does a small sample run if none exists. He sums the `usage` fields, which hold the token counts, across all cases. His eval is model-graded, with a judge model scoring each answer, so the judge calls go into the sum as well. Multiplying the totals by the per-token prices gives the cost of one pass at one rep, the base figure for pricing the whole hill-climb.